**Designing a database schema for Claude Fable 5.2 chat history. Anything special about storing the thinking parts?**

Two things shape the design. First, store every `thinking` block exactly as you received it. Each one goes back to the API unchanged on every turn, and that includes empty blocks, so don't let a cleanup step trim, rewrite, or filter them.

Second, record which account produced each conversation. The API drops Claude Fable 5.2 thinking blocks that came from another account. To keep those blocks when you replay a stored conversation, send it through the account that produced it or through an account linked to that one. An account column on the conversation record lets your replay code pick the right one.